Anyone relying on the current MCP Inspector should expect it to be officially deprecated, with the end of Q2 as the planned date. The Inspector V2 Working Group of the Model Context Protocol community intends to take that code off the `main` branch of the `modelcontextprotocol/inspector` repository and keep it on a maintenance branch. That branch is named `v1.x`, and the WG Leads own the migration, which the charter lists with the status Planning.